AI Fluency for pK-12 Train the Trainer, offered on Claude Academy, hands educators a workshop kit that is ready to run. The kit contains a slide deck with its facilitator guide, along with a learner workbook that holds grade-band exercises. Together these materials are what an educator needs to lead an AI fluency session for colleagues.